A setup-added certificate authority (CA) on a Claude Enterprise MCP tunnel is a diagnostic sign when the install worked before. If an Owner (Owner or Primary Owner) opens the tunnel's page in claude.ai and finds under **Certificates** that setup added a new CA, the install's stored CA was lost. The repair is to switch the install to the new CA with OpenSSL 3. Do the work in the cluster on Helm, or on the first host on Docker Compose. For a research preview tunnel in claude.ai, the repair applies only on release 3.0.0 or later.